**Q: If I sign the Claude for Legal CLA, Anthropic owns my code and I can't reuse it elsewhere, right?**

That isn't what it says. The Claude for Legal Individual Contributor License Agreement v2.2 states that it "does not change your rights to use your own Contributions for any other purpose." What you give is a license, granted to Anthropic, PBC and to recipients of software that Anthropic distributes. Apart from that license, you reserve all right, title, and interest in and to your Contributions. Someone who submits a piece of their own original work to Claude for Legal therefore keeps the rights they had to use it in another project of theirs, as far as this agreement is concerned.